Farah maintains her company's internal Claude add-ons in a Git repository and wants them available to everyone using Claude Desktop. She searches the admin web page for a place to upload the files and wonders whether Anthropic will end up with a second copy.

With the Enterprise Admin Console, she points to the content and doesn't hand it over. The console stores marketplace locations (where the plugins are found) and installation settings. It doesn't store plugin or skill content, which stays in the organization's own repositories or on devices, so Anthropic doesn't keep it.

One path still carries that content off the device. When Claude reads a plugin or skill, what it reads becomes part of the conversation, and the conversation goes to the organization's inference provider. Data handling from that point depends on which provider Farah's company uses.